For months, a warehouse software team has run a nightly script that fetches a fresh token for its inventory MCP server and stores it for a restocking agent. The agent works for no single user, and the script breaks whenever a token expires early.

Workload authorization grants in Claude Managed Agents make the script unnecessary, provided the MCP server supports them. The feature is in beta and available by request. The team adds a `wag` credential to a vault and registers its issuer URL with the server's authorization server. Anthropic then signs short-lived grants and exchanges them for access tokens.

Tokens are obtained on demand: Anthropic asks for the first one when a call first needs it. A replacement is requested in two cases, when the current token is close to expiring and when the server responds with a 401. The team has no token to create, store, or rotate.